**Four levels at which a spend limit can live**

A limit can target one member, identified by a `user_id` from the Admin API users endpoints, under type `user`. It can be a seat tier default under `seat_tier`, with a fully-qualified value like `enterprise_tier_1` or `enterprise_standard`. It can be a group default under `rbac_group`, keyed by `rbac_group_id`, or the organization-wide default under `organization`, which has no fields. The Claude Enterprise Admin API, a public beta for Enterprise plans with usage credits enabled, calls this level the scope. More types may be added, so code reading `scope.type` should pass over an unrecognized value without failing.